**Decision guide: getting a local MCP server to Claude users**

You have an MCP server that runs on the user's machine, and you need a way to deliver it. The audience determines the route.

**You want a listing in the Claude directory.** Include the local server in a plugin and submit the plugin. An MCP Bundle (MCPB), the `.mcpb` zip archive that Claude Desktop installs as a desktop extension, can't be submitted: desktop extension listings in the directory are deprecated, and the directory has stopped accepting MCPB submissions. If the server doesn't have to be local, a remote MCP server is the other route to a listing, and it reaches people on every surface.

**You want to share privately with particular people.** Build the `.mcpb` file and give it to them. Users install the file themselves in Claude Desktop. Installation is per-user, so five recipients means five separate installs, each on that person's own system.

**You want to deploy across a Team or Enterprise organization.** Build the `.mcpb` file and use the organization's desktop extension controls, which include uploads, the allowlist and device keys. With these controls, an extension can be uploaded for the organization and the set of extensions that members install can be limited.

| Goal | What to ship |
| - | - |
| Directory listing for a local server | A plugin that includes the server |
| Private distribution | A `.mcpb` file that each user installs |
| Team or Enterprise rollout | A `.mcpb` file uploaded for the organization |